A time read off a routing and a time that Fusion produced with library feeds deserve different amounts of trust, so an estimator needs both the method and the origin of the cutting data. The origin is `plant_library`, `estimator_entered`, `fusion_default` or n/a, shown under Cutting data basis. The method is routing, actuals, CAM path, feature path or first principles, shown under Path. Claude for Manufacturing's quote-build skill fills both columns for every operation on its internal sheet.